A chat built on the Claude API can have every follow-up request reuse the whole conversation that came before it. To get that behavior, take the turn just appended to `messages`, find its final content block, and mark that block as a prompt caching breakpoint. The field to set is `cache_control`, shown here in pseudocode on the latest user turn:

```json
messages[-1].content[-1].cache_control = {"type": "ephemeral"}
```